While tracing a failed signature check on Anthropic's beta Access Transparency transparency log, you may notice one more key hash beside the ECDSA one. Checkpoints signed on or after February 5, 2027 carry it. Whether it matters depends on your `axt-verify` release: if that key is not built into the release, its hash is never the explanation, and the cause lies elsewhere. The hash belongs to the ML-DSA-65 key.